Hana, a data engineer, spends whole afternoons in one long Claude Code conversation. She wants a say in how long the cached prompt for that conversation lasts, and she would prefer that no summary of the conversation be written ahead of time while there is still room in the context.

Each wish has its own setting. `promptCacheTtl` chooses the prompt cache lifetime for the main conversation. `precomputeCompactionEnabled` can stop Claude Code from writing the compaction summary in the background before the context fills up.

Both keys work in any of the four settings files: user (`~/.claude/settings.json`), project (`.claude/settings.json`), local (`.claude/settings.local.json`) or managed, which is what an organization deploys. Because these are personal preferences, Hana adds them to her user file.